# Questions and answers: requests, responses and tool input in anthropic-sdk-python reviews

These answers come from REVIEW.md, the review instructions of the anthropics/anthropic-sdk-python repository.

**May SDK code tidy up a request before sending it?**
No. Code that validates, reorders, defaults or drops part of a request the caller built is reported as Important, and so is a client-side copy of validation that the API does.

**What if the API returns something newer than the SDK version knows?**
Code that fails on an unknown enum member, union variant or field is an Important finding.

**Can new code check an API response at runtime?**
A new check is reported where the code could go on without it. The rule reaches a model's tool input, and it also covers runtime type checks of input that the caller's types cover, even in a language that doesn't enforce them. Being more idiomatic or more robust does not excuse a check, and neither does a clearer error for a value that would fail anyway.

**Which checks fall outside that rule?**
There are four. A tool runner may parse a model's tool input into the tool's declared type. An optional value may get a null check. A value that decides a security or permission question may be checked. Code may also guard a read into an error body that may not be an object, where the read would otherwise throw, though the fields it reads still pass through as-is.

**What happens to undeclared keys in tool input?**
Code that drops keys a model does not declare from tool input Claude wrote is Important. Keys that a parsed model does not declare, which stay on the parsed object, are not reported.